**Using a Files API upload in a vision request**

Suppose an image has already been uploaded through the Files API, and you want Claude to read it in a Messages API request. The request can refer to that upload from the `source` object of its image content block. The source type that does this is `file`. The other two types work differently: `base64` embeds encoded image data, and `url` names a web address.